**Once `ZoomCobrowseSDK.init` succeeds, the cobrowse session is live, correct?**

No. In the Zoom Cobrowse SDK, a successful `ZoomCobrowseSDK.init` only hands you a `session` object. Starting the session is a separate step with two parts. First, the customer page fetches a JSON Web Token (JWT) from your own token server. Second, it passes that token to `start` on the session object that init returned:

```javascript
// token is the JWT fetched from your token server
session.start({ sdkToken: token });
```

The Cobrowse get-started guide in the Zoom plugin for Claude has the token come from your server because JWT signing must happen server-side to protect the SDK Secret. The option name is `sdkToken`.